**Q: Our team reviews more than single commits. What other jobs is the playground skill's diff review template suggested for?**

The diff review template, part of the playground plugin in anthropics/claude-plugins-official, describes HTML playgrounds where users comment on diff lines and copy out a review prompt. It gives five example topics:

- Git commit review covers a single commit diff with line comments.
- Pull request review covers multiple commits, with file-level and line-level comments.
- Code diff comparison shows code before and after refactoring.
- Merge conflict resolution shows both versions with annotations.
- Code audit is a security review with findings per line.

Of these five, pull request review is the one that mentions file-level comments in addition to comments on lines.